The AWS Serverless plugin in the Claude plugin marketplace has skills that activate automatically based on context. Its listing suggests five prompts to try: "Create a new Lambda function triggered by an SQS queue", "Deploy my serverless app using SAM", "Set up an EventBridge rule to route events to my Lambda", "Build a durable function workflow with retry and checkpoint logic" and "Help me debug cold starts in my Lambda function".